`str_replace`, a command of the Claude API's text editor tool (`str_replace_based_edit_tool`), swaps the text in `old_str` for the text in `new_str` and should match exactly one location. If it matches multiple locations in the file, the application that runs the tool should return an error `tool_result`. This example reports the number of matches and asks Claude for more context:

```json
{
  "type": "tool_result",
  "tool_use_id": "toolu_01A09q90qw90lq917835lq9",
  "content": "Error: Found 3 matches for replacement text. Please provide more context to make a unique match.",
  "is_error": true
}
```